An inspector has just filed a report on three out-of-tolerance parts and notices that the column for the likely cause on the quality dashboard says "not yet". Nothing has gone wrong. The claude-for-manufacturing plugin's quality register record contract has each field written by the skill that knows it at that moment.

When `ncr-writeup` writes the nonconformance report (NCR), the NCR fields and the status are known, so it fills those. The investigation fields become known only when `root-cause-capa` drafts the 8D investigation, and that skill writes them then. A skill never writes a field it does not know yet. It leaves the field null, and the page shows *not yet*. Until an 8D is drafted for the inspector's parts, `eight_d_step` stays null.